Two sessions created from the same Claude Managed Agents agent can begin in different states. One reports `running` at once, its agent loop already started. The other reports `idle`, has begun no work, and gets its sandbox provisioned when it first needs one. The difference lies in the create request: the first carried a non-empty `initial_events` array, while the second either left that field out or sent an empty list, which counts as leaving it out.